An inventory tool for craft breweries serves one brewery through its own Claude Platform workspace. The brewery has asked for its details to be erased but will remain a customer, so the developer hopes to point the existing workspace at a fresh record.

That swap isn't possible. The record is a user profile (`uprof_` ID), and the user profile attached to a workspace can't be changed. Files and other data don't move between workspaces either. The brewery needs a second workspace:

1. Set up a new workspace for the new user profile and move the brewery's requests to it.
2. Find each workspace attached to the old profile, take out what is still needed, and delete what must be erased.
3. Archive those workspaces, which is irreversible and stops their requests.
4. Delete the old profile.

If the brewery is offered zero data retention (ZDR), check the rules for replacing a user profile first.